**Applied but not yet approved**

An organization that has submitted its application and heard nothing back can't treat Claude Opus 5.6 as covered by its legacy zero data retention (Legacy ZDR) arrangement. Anthropic's approval is what brings the model under that arrangement, and some applicants don't receive it. This waiting period affects organizations without an account team that need to apply, that is, those not already qualifying for Enterprise Frontier Safeguards. They submit the application in the Verification Portal.